Falling back from one Claude model to another can't be delegated to the server when requests go to `bedrock-runtime` on Amazon Bedrock. If existing code sends the `fallbacks` parameter, it is asking for server-side fallback, a feature this endpoint lacks. Drop the parameter and handle the switch in your own application, following what Claude Platform calls the client-side fallback pattern.